A laundromat chain's operations agent logs machine lookups, and its developer wants to separate those Claude made itself from those its scripts made. The current guess checks whether a block of code appears earlier in the response.

The Claude API states the origin outright. Every `tool_use` block includes a `caller` field. Its `type` is `"direct"` for traditional tool use and `"code_execution_20260120"` for programmatic tool calling, in which Claude's code calls the tool from a code execution container (tool version `code_execution_20260120` or later, on a supported model such as `claude-sonnet-5`). Given a block parsed from the JSON response into a Python dict:

```python
if block["type"] == "tool_use":
    from_code = block["caller"]["type"] == "code_execution_20260120"
```

Do not compare against the version sent in the request. A request that declares `code_execution_20260521` still gets calls tagged `code_execution_20260120`, so a check for the newer string would never match.